The night before submitting her dissertation chapter, Priya looks at the quotation her whole argument rests on. She copied it from notes that Claude organized during her literature review and never opened the paper to confirm it. Can she leave it as is?

She should check it first. Claude is excellent at tracking evidence across a literature review, but any quote that is central to an argument should be double-checked against the original paper before the work is submitted. The work divides cleanly. Claude helps by finding the relevant passages quickly, so Priya can ask it where in the paper the statement appears. She then opens the original paper and verifies the exact wording herself. She repeats this for each quote that her argument depends on.